Warming the Claude API's prompt cache has to happen alongside the user's typing, yet it should be complete by the time the actual question is sent. In Python with the `AsyncAnthropic` client, the Claude Cookbook meets both needs for speculative prompt caching by launching the one-token request as an asyncio task and awaiting it on submission. In the code, `initial_message` holds the context marked with `cache_control`.

```python
import asyncio
from anthropic import AsyncAnthropic

client = AsyncAnthropic()

async def sample_one_token(client, messages):
    await client.messages.create(
        model="claude-sonnet-5-5",
        max_tokens=1,
        system="You are an expert systems programmer helping analyze database internals.",
        messages=messages,
    )

# the user begins typing
cache_task = asyncio.create_task(sample_one_token(client, [initial_message]))

# the user submits
await cache_task  # warming is complete; send the real request next
```